Smart-home devices come and go while a household assistant is mid-chat: a thermostat plugin connects, and later a door-lock integration is switched off. The developer's code rebuilds the `tools` list each time. On Claude models with preserved thinking, editing `tools` makes the thinking already in the conversation invalid, unless the tool is a deferred one.

The Claude API handles these events with an appended system message, on a model that accepts system messages. To give Claude the thermostat tool, the app appends a system message with a `tool_addition` block. To take away the lock tool, it appends one with a `tool_removal` block. The request also needs the beta header that applies to the case at hand. The `tools` parameter stays as it was.

An MCP server that connects partway through a conversation is handled the same way as a plugin.